**Promoting code doesn't carry the uploads along**

A developer at an appliance maker builds a repair assistant on the Claude API. During testing she uploads product manuals as files and runs batches of sample questions, all in a staging workspace. Her launch plan says only "point the app at production," and it assumes the manuals will be waiting there.

They remain in staging. A workspace is a division of a Claude Console organization, such as one per team or environment. Each request to Claude runs in one workspace, and the files and batches that a request creates stay in that workspace. Her manuals and test batches were created by staging requests, so staging holds them.

She adds a launch step: make the requests that create the manual files in the production workspace. Batches that production needs are likewise created by requests that run in production.